**What should replace Claude Sonnet 4.5?**

*Inherited a service that still calls it. Is Claude Sonnet 5 the natural next step?*

Anthropic recommended Claude Sonnet 5.5 (`claude-sonnet-5-5`) as the migration target. That recommendation came on September 30, 2026, when it announced the deprecation of Claude Sonnet 4.5, model ID `claude-sonnet-4-5-20250929`. The same announcement scheduled the model's retirement on the Claude API for November 30, 2026, two months later. That date was stated for the Claude API specifically. Search the service's config for the full dated ID to find every call. Check the requests against Claude Sonnet 5.5's restrictions too: at its launch, for instance, `tool_choice` types `any` and `tool` returned a 400 error.